Someone with permission to manage the whole organization has to take part in setting up a self-hosted Agent Proxy for Claude Code, a feature in public beta. That person opens claude.ai/admin-settings/cloud-environments, which is the **Cloud environments** page under **Organization settings**. The permission and the page are both needed for one item on the prerequisite list, which is issuing the Agent Proxy key.